A dental clinic's reminder-message writer, built on the Claude API, has been tested three ways. Its developer opens the eval report and counts only two sets of results. The third run, saved in a folder called `v2-shorter-replies`, is nowhere, and no error appeared.

The folder name is the cause. The eval report builder used by `/claude-api build-eval` reads one directory per variant, meaning one tested version of the app. It accepts only `baseline` or `v<N>`, the letter `v` followed by a number, such as `v1` or `v2`. Anything else, including names like `v1-better-prompt` or `variant_a`, is ignored silently.

Renaming the folder to exactly `v2` lets the builder recognize it. The words "shorter replies" belong in the first line of that variant's `change.md` file.